`ContentBlock[]` is the type of `response.content` in the Claude API TypeScript SDK. `ContentBlock` is a discriminated union, meaning that a block's `.type` field tells TypeScript which kind of block it is. Writing `content[0].text` without checking `.type` first makes TypeScript report an error, so each block is narrowed before `.text` is read.

```typescript
for (const block of response.content) {
  if (block.type === "text") {
    console.log(block.text);
  }
}
```